**An empty `revoked_connection_ids` array**

`revoked_connection_ids` reports which Linked billing connections a call to `https://auth.claude.com/v1/oauth/revoke` ended. When it's empty, the call found nothing to end. The usual causes are a connection that had already ended and an unknown ID. To confirm the outcome, check the link status as your app's operator service account, with its access token in `ANTHROPIC_AUTH_TOKEN`, and read `connection_status.type`. Claude Platform OAuth is in beta.

```bash
curl "https://api.anthropic.com/v1/user_profiles/uprof_01HV9Z?oauth_app_id=clid_01ABcDeFgHiJkLmNoPqRsTuV" \
  -H "authorization: Bearer $ANTHROPIC_AUTH_TOKEN" \
  -H "anthropic-version: 2026-10-21" \
  -H "anthropic-beta: user-profiles-search-2026-08-30"
```